`succeeded()` on a batch result opens the path to Claude's reply in the Anthropic Java SDK. For a Message Batches API `response` of type `MessageBatchIndividualResponse`, the succeeded value has a `message()`, the message has `content()` blocks, and each block's `text()` is checked with `ifPresent`.

```java
String id = response.customId();
response.result().succeeded().ifPresent(ok ->
    ok.message().content().forEach(block ->
        block.text().ifPresent(text -> System.out.println(id + ": " + text.text()))));
```

Every printed line starts with the request's custom ID.